A budget spreadsheet built for Claude Opus 4.6, 4.5 or 4.1 can undercount on Claude Opus 5.6. The newer model costs less per token than those three, but identical text may use more tokens, so estimates and limits should go up. If requests include images, verify the costs again and verify the coordinates again. The Claude Opus 5.6 migration checklist covers this under allowing for higher token counts and rechecking costs and coordinates.